**Questions a new Claude Console administrator tends to ask**

*Why script organization changes when the Claude Console has screens for them?*
The Admin API lets code manage members and their roles, invites, workspaces and workspace members, and API keys. Teams commonly use it to automate onboarding and offboarding, manage workspace access, and audit API keys.

*Does it matter what kind of organization we have?*
Yes. The Admin API serves both Claude Console and Claude Enterprise organizations, but most of its overview documentation applies only to Claude Console. The roles differ as well: Claude Enterprise has its own set, which includes owners and a primary owner.

*Which roles can a member of a Claude Console organization hold?*
There are five organization-level roles, and all of them can use the playground. A `user` can do only that. A `claude_code_user` can also use Claude Code, a `developer` can also manage API keys, and a `billing` member can also manage billing details. An `admin` can do everything the other four can, and can manage users.

*Our `developer` manages API keys. Can she create a Console Admin API key?*
No. A Console Admin API key, recognizable by its `sk-ant-admin...` prefix, can be provisioned only by an organization member with the admin role. Requests carry it in either the `x-api-key` header or the `authorization: Bearer` header.

*Could she get an admin access token instead?*
Not with her current role. A user needs the admin role to obtain an access token with the `org:admin` scope. That token is sent in the `authorization: Bearer` header.